Consider an operator with a GKE (Google Kubernetes Engine) cluster, and another whose non-GKE nodes also host web services. Neither is ready to run self-hosted Claude Managed Agents sandboxes as ordinary containers. The first needs a cluster outside GKE that meets the requirements for other clusters, apart from the sandboxed runtime. The second needs nodes that run sandboxes and nothing else. Both conditions are prerequisites for the standard container runtime, `runc`, which lets agents' commands share the node's kernel.